**`strictKnownMarketplaces` source objects**

`strictKnownMarketplaces` is the Claude Code managed setting that allowlists plugin marketplace sources, meaning the repository, URL, or local path a plugin catalog is fetched from. Its value is a list of source objects:

```json
{
  "strictKnownMarketplaces": [
    { "source": "github", "repo": "your-org/approved-plugins" },
    { "source": "git", "url": "https://gitlab.example.com/tools/plugins.git" },
    { "source": "url", "url": "https://plugins.example.com/marketplace.json" },
    { "source": "file", "path": "/opt/marketplace/marketplace.json" },
    { "source": "directory", "path": "/opt/marketplace/plugins" }
  ]
}
```

The `github` and `git` types accept optional `ref` and `path` fields, and `file` and `directory` take absolute paths. Most entries match exactly. The exceptions are `hostPattern` and `pathPattern`, which are regular expressions, and `github` owner wildcards, which match by owner.